Months ago, Daniel gave a reporting service account admin rights in the finance analytics workspace to get a prototype moving. Now he wants to lower those rights, and his draft script removes the account and then adds it back with a smaller role.

The removal step is unnecessary. When a service account is already an explicit member of a workspace, the Claude API's Add Workspace To Service Account endpoint replaces its `workspace_role` with the value in the request. Daniel sends one call to `POST /v1/organizations/service_accounts/{service_account_id}/workspaces`, using an OAuth access token with the `org:admin` scope (an Admin API key is not accepted):

```json
{"workspace_id": "workspace_id", "workspace_role": "workspace_user"}
```

The same behavior deserves care in reruns: a provisioning script that repeats the call with a different role overwrites the role that the account held before.